**I ticked the New Look box for Claude Code in VS Code, reloaded the window, and everything looks exactly the same. What now?**

Update both VS Code and the Claude Code extension, then reload the window once more with **Developer: Reload Window** from the Command Palette. That is the fix when you have checked the box for `claudeCode.newLook` and the design of the chat panel and sessions list hasn't changed after a reload.

Keep in mind that the reload has to be run in each open VS Code window, and that changing the setting calls for version 2.1.333 or later of the extension. To confirm the result, type `/` in the prompt box: a **Turn off new look** entry means New Look is on in that window.